**Q: As the admin, I want Claude Code's log events in one collector and everything else in another. How do I split them for the whole org?**

Set the per-signal variable for that signal in managed settings. A per-signal endpoint replaces the generic endpoint for its own signal only:

```json
{
  "env": {
    "OTEL_EXPORTER_OTLP_ENDPOINT": "http://localhost:4317",
    "OTEL_EXPORTER_OTLP_PROTOCOL": "grpc",
    "OTEL_EXPORTER_OTLP_LOGS_ENDPOINT": "http://localhost:4318/v1/logs",
    "OTEL_EXPORTER_OTLP_LOGS_PROTOCOL": "http/protobuf"
  }
}
```

Should the second collector need its own credential, a per-signal one such as `OTEL_EXPORTER_OTLP_LOGS_HEADERS` can go in managed settings too. When it does, Claude Code (v2.1.217 or later) removes the endpoint a developer set for that signal. This approach isn't for sessions exporting to the Enterprise Admin Console's collector, whose destination is changed in the console.